**Have kubectl access, need to fill in the Kubernetes issuer form on Claude Platform. Where do the URL and the keys come from?**

Your cluster reports both. For the issuer URL, read the OIDC discovery document:

```bash
kubectl get --raw /.well-known/openid-configuration | jq -r .issuer
```

For the signing keys, which you need when registering the Workload Identity Federation issuer in `inline` mode, run this from inside the cluster:

```bash
kubectl get --raw /openid/v1/jwks
```

The first result becomes `issuer_url`. The second arrives wrapped as `{"keys": [...]}`, and you register only the contents of the `keys` array, entries such as `{ "kty": "RSA", "kid": "...", "n": "...", "e": "AQAB" }`. With inline keys, repeat the second command and update the issuer whenever the cluster rotates its signing key.